**We don't deploy with CloudFormation or Terraform. How do I build the Enterprise Frontier Safeguards roles for our S3 bucket by hand?**

For customer-owned storage on Amazon S3 in the Enterprise Frontier Safeguards beta, go to the **Create in AWS** step of the Claude Console's **Connect storage** dialog. Select **CloudFormation** to download the template, since you'll copy from it, and then select **Your own tooling**, which lists role ARNs.

Make one IAM role per listed ARN, named exactly as the ARN names it. Give each role the entire trust policy and the permissions that the template defines for it. For the `transcripts` and `review` roles, look for the permissions in `TranscriptsRolePolicy` and `ReviewRolePolicy`. The copies then need your external ID and your own values filled in.